The `status` skill belongs to the legal-clinic plugin, Claude for Law School Clinics, in Anthropic's claude-for-legal GitHub repository. It writes a case status summary for one of three audiences and then routes that summary for supervision according to who will read it. The routing follows the clinic's config file at `~/.claude/plugins/config/claude-for-legal/legal-clinic/CLAUDE.md`. A student picks the audience with an argument:

```
/legal-clinic:status client
```

```
/legal-clinic:status internal
```

```
/legal-clinic:status court
```